`voyage-context-4` and `voyage-context-3` are Voyage AI's contextualized chunk embedding models. They produce chunk-level vectors that capture the full context of the document without manual metadata augmentation. `voyage-context-4` is optimized for general-purpose and multilingual retrieval quality, and `voyage-context-3` is its previous generation. Both are called with `contextualized_embed()` instead of `embed()`, and both support dimensions of 1024 (default), 256, 512, and 2048.